Nights and weekends used to be quiet for an on-call engineer who looks after her company's build and test machines. Her team is adopting coding agents, and she wants to know whether load will spread evenly across the week. Sachin Malhotra reported a mixed pattern at Anthropic in his September 14, 2026 article on scaling test impact analysis, the practice of selecting which tests run on each change. The floor of continuous integration (CI) activity rose, because agents push code overnight and on weekends. Activity nevertheless remained bursty, because human engineers still drove and approved a significant amount of pull requests. By his account, Anthropic therefore had both a higher minimum level of CI activity and continuing spikes.